"Binding evidence beyond the objective" is section 1 of the dossier template in binder-gauntlet, Anthropic's skill for designing and checking de novo miniprotein binders. It begins with a table setting the predictors used in design/scoring against the predictors used for checking. For each design it then reports a summary of interface confidence per predictor × seed, DockQ / iRMSD (interface RMSD) to the designed pose, and a consensus call. One sentence addresses independence by saying which checking models share training data or architecture with the design tools.